Didit, an identity verification and fraud screening plugin in the Claude marketplace, states its coverage in three figures: 220+ countries, 14,000+ document types and 48+ languages. Its listing also offers 500 free verifications every month. All four numbers are claims made in the Didit listing, which describes the Didit MCP (Model Context Protocol) server.